The Messages API and Claude Managed Agents are the two Anthropic surfaces that the `claude-api` Agent Skill documents. The Messages API is the primary surface, and it handles single requests, streaming chat, tool use, batch processing, prompt caching, structured outputs and custom agent loops. Claude Managed Agents, in beta, is hosted by Anthropic and runs server-managed stateful agents. It offers tool execution hosted by Anthropic, agent configs that persist, and a sandbox for each session.